**I'm writing a parser for the response after updating a key in the Claude API. What comes back on success?**

A successful call to Update API Key (`POST /v1/organizations/api_keys/{api_key_id}`) answers with HTTP 200 and an `APIKey` object, the API's record of that key. Anthropic's example response contains eleven top-level fields: `id`, `created_at`, `created_by`, `expires_at`, `key_type`, `name`, `partial_key_hint`, `principal`, `scope`, `status` and `type`.

In that example, `type` has the value `"api_key"`, `name` is `"Developer Key"` and `status` is `"active"`. The fields `created_by`, `principal` and `scope` are nested objects, while `created_at` and `expires_at` are timestamps such as `"2024-10-30T23:58:27.427722Z"`.